Setup stalls at step one for a developer adding per-salon attribution to an appointment-reminder writer. The product calls Claude Models on Google Cloud (Google managed), and her attempt to connect the production project to the company's Anthropic organization is turned down. A colleague recalls that a sister brand connected the same project to its own organization last year.

That history is one known cause. To send user profile IDs, which attribute requests to end customers, a Google Cloud project has to be linked to the organization that creates the user profiles. The Verification Portal refuses an account or project that is already linked to another organization. Nobody at either brand can unlink it themselves, so moving the link means contacting the Anthropic account team. The portal also limits how many accounts or projects can be linked, and the account team handles that case too.